A junior designer had basic questions about how her agency handles client approvals, but she held back from asking them in "Ask Your Org". Everyone had the same project in their sidebar, and she pictured her teammates scrolling through what she typed.

They cannot browse it that way. "Ask Your Org" is Claude's enterprise search project on Team and Enterprise plans, and although it is available across the organization, conversations inside it are private to the person who has them. They work like other Claude conversations: they stay private unless she chooses to share one manually. She can ask her questions, and share a useful answer with a teammate if she decides to. One qualification applies on Enterprise plans, where conversations follow the organization's data retention policies.